**I'm new to MCP. On the day a new spec version comes out, what gets published, and do I have to wait for the SDKs to catch up?**

For Tier 1 SDKs (a tier in the MCP SDK tiering policy), stable support is due first. SEP-3398, the Model Context Protocol (MCP) process proposal accepted on 2026-10-14, has them publish stable support before the specification is published, consistent with their existing feature-support commitments. An individual SDK's delay does not postpone the specification, though. Release day brings the dated specification, the release notes, implementation and migration guidance, and the SDK readiness summary. Protocol versions keep their date-based format.